`version` is an optional Number argument of `anthropic_beta_bedrock_agent`, the data source in the public beta Anthropic Terraform provider that retrieves a Managed Agents agent on Amazon Bedrock. It selects which version of the agent is read. When the argument is omitted, the most recent version is returned. A value that is specified must be at least 1.

```hcl
data "anthropic_beta_bedrock_agent" "example" {
  agent_id = "<agent ID>"
  version  = 1
}
```